Rosa runs a small catering business and spends most weeks away at events. Letters from suppliers and her own household post pile up at an address she rarely visits, and she wants to deal with them from the assistant she already uses on the road.

LZ Virtual Mail is a listing in the Claude Marketplace for LegalZoom Virtual Mail, and its tagline is "Manage your physical mail from anywhere." LegalZoom Virtual Mail digitizes postal mail, both business and personal, so it covers each kind of post that Rosa receives. The listing lets her find, understand and manage that digitized mail directly in Claude. She would start from the "Add to Claude" button on the listing page, and she needs a LegalZoom Virtual Mail account for it to work.